**Q: Whenever I ask an AI about my research I get bland, generic replies, and I'm tired of re-explaining my project in every new session. Does Claude Academy's course for scientists deal with that?**

It does. AI Fluency for Scientists (beta) explains that AIs tend to give generic answers unless they have context about your work. Its part titled "Give AI the context and goals it needs" shows what an AI needs to know to be helpful, and how to make that context persist from one session to the next. You finish it with an AI that already knows your research, your methods and your goals, along with five experiments to try with it.